**Looping over every organization marketplace without pagination code**

Python code that walks through a Claude Enterprise organization's plugin marketplaces needs no page handling of its own, since the SDK requests the next page when iteration reaches the end of the current one. Passing `owner_type="organization"` leaves out members' personal marketplaces. The method is `client.organization.plugin_marketplaces.list`:

```python
client = anthropic.Anthropic()

marketplaces = client.organization.plugin_marketplaces.list(owner_type="organization")
ids_by_name = {marketplace.name: marketplace.id for marketplace in marketplaces}
```

To fetch one marketplace by a known `marketplace_` ID, the Plugins API offers `GET /v1/organizations/plugin_marketplaces/{marketplace_id}` under the `read:plugins` scope, exposed in Python as `client.organization.plugin_marketplaces.retrieve("marketplace_...")`.